**Q: First project on the Claude API. Do I just pick the most expensive model?**

Price alone is a poor guide. Picking a Claude model is a trade among three things: capabilities, speed, and cost. Anthropic's guide "Choosing the right model" covers how to weigh them.

The lineup shows how speed and cost vary, with base prices per million input / output tokens:

- Claude Fable 5.2: $8 / $40, moderate latency
- Claude Opus 5.6: $4 / $20, moderate latency
- Claude Sonnet 5.6: $2 / $10, fast
- Claude Haiku 5.5: from $0.10 / $0.50, fastest

Anthropic positions Claude Opus 5.6 as the starting model for most workloads. It is built for long-running agentic coding and knowledge work.